In a pull request for a music-licensing research agent, a teammate added the app's identifier to the sandbox's settings file "for completeness". The reviewer isn't sure whether it matters. Each record label pays for its own Claude usage.

It does matter. When a configuration profile of type `user_oauth` carries a `client_id`, the Anthropic SDK expects a refresh token in the file and refreshes the token itself. Linked billing, part of the Claude Platform OAuth Beta Service, calls for the opposite in a sandbox: it holds only the customer's access token, never the refresh token, and the back end does the refreshing.

The reviewer asks for the field to be deleted, leaving `configs/customer.json` like this:

```json
{
  "version": "1.0",
  "authentication": {
    "type": "user_oauth"
  }
}
```